Devon, a freelance developer, has added Zoom's customer support kit to a gym chain's Android app. His question is basic: which calls start the kit itself and give it its context, as opposed to starting a single chat?

The Zoom plugin's Android reference map, in the GitHub repository anthropics/knowledge-work-plugins, answers under its common methods. For the Zoom Contact Center Android SDK, it groups two calls under SDK init and context:

```
ZoomCCInterface.init(...)
ZoomCCInterface.setContext(...)
```

Both are called on `ZoomCCInterface`, one of the SDK's core types. The map writes their arguments as `...`, so Devon gets the real parameters from the primary reference at https://marketplacefront.zoom.us/sdk/contact/android/index.html. He should not confuse `ZoomCCInterface.init(...)` with `init(item)`. The map lists the latter separately, as a service lifecycle method alongside `login()`, `logoff()` and `fetchUI()`.